**`turn.complete` (Claude Code mods)**

`turn.complete` fires when a turn ends, where a turn is everything Claude does in answer to one prompt. It also fires for a turn the user interrupted, with `e.isAborted` equal to `true`, and for a subagent's turn, with `e.agentId` set. A Claude Code mod's hook reads four more fields: `e.reason` is `answer`, `aborted`, `refusal`, or `error`; `e.answer` is Claude's final text; `e.durationMs` is how long the turn took; and `e.usage` holds the turn's token totals.